**Q: We run a fixed MCP set with `managed-mcp.json`, but the team misses their claude.ai connectors in Claude Code. Can both coexist, cloud sessions included?**

They can coexist, with one exception. The `allowAllClaudeAiMcps` setting loads the claude.ai connectors that Claude Code fetches itself alongside `managed-mcp.json`, the file that otherwise holds exclusive control over MCP servers. Deliver the setting from a managed settings source, such as server-managed settings, `managed-settings.json`, an MDM profile, or the registry. It has no effect elsewhere.

The exception concerns cloud sessions. If the host that runs a cloud session has a `managed-mcp.json`, that file still suppresses the session's connectors, even with `allowAllClaudeAiMcps` set.